Five confirmations stand between a cease-and-desist draft and its sending. Validity comes first: a registration must be pulled from the register instead of assumed, or the right must be solidly common law with evidence of acquired distinctiveness. The claim must be colorable, one that a reasonable practitioner would make on the facts, and the demand proportionate to the conduct. The person with authority to start a fight must have approved. Last, the Step 5.5 diligence on the counterparty must have been presented and confirmed, without exception. The user is asked for these at the pre-delivery gate of the ip-legal `cease-desist` skill in Anthropic's claude-for-legal repository.